Amara wants Claude Code to be nudged whenever it writes an unfiltered database query in her multi-tenant app. She has drafted a full page of explanation and is unsure where the text, the label, and the search pattern each belong.

She is writing a custom rule for the security-guidance plugin's per-edit pattern check, in `.claude/security-patterns.yaml` (PyYAML must be importable):

```yaml
patterns:
  - rule_name: tenant_unfiltered_query
    regex: "\\.objects\\.all\\(\\)"
    reminder: "Multi-tenant code must filter by org_id."
```

The string `rule_name` is the identifier shown in the warning. The string `reminder` is the warning text appended to Claude's context, and it is capped at 1 KB, so her page has to shrink to fit. The match comes from either `regex`, a Python regex string matched against the edited content, or `substrings`, a list of literal substrings. She supplies one of the two.